**Review policy as a file: REVIEW.md in the AI-native SDLC**

Stage 5 (Deploy) of Anthropic's AI-native SDLC playbook opens with three principles. Review runs in both directions, governance is enforced as the agent acts, and "the agent does everything up to the production gate and nothing past it." Both directions means that Claude reviews incoming pull requests against the organization's policies and also addresses comments left on its own PRs. Every PR receives an identical set of review passes, with findings ranked by severity, which leaves humans to judge intent and risk.

Those passes are written down by the tech lead in REVIEW.md, a file at the repo root. The playbook divides it three ways. One pass looks for bugs and logical errors, another for security problems and vulnerabilities, and the third for compliance against spec.md (the requirements spec), plan.md (the implementation plan) and design principles. The file also draws the line between an Important finding and a Nit, and it lists what to skip.

Two routines keep the setup current. The first updates CLAUDE.md, the instruction file that steers the agent. When review flags a mistake for the second time, the correction is added to CLAUDE.md as part of that same review, and since review reads CLAUDE.md, the mistake is caught from the next PR onwards. Review also points out when a change has left CLAUDE.md outdated. The second routine is monthly: the tech lead rates findings so the reviewer improves and caps Nit volume in REVIEW.md. Generated paths and anything CI already enforces are excluded.